**Which recurring jobs survive a Claude Desktop move to Claude Enterprise**

Work that a user set to run on a schedule in Claude Desktop on a cloud provider mostly carries over to Claude Enterprise without any action, enabled or disabled just as it was. One kind is left behind: a scheduled Code task whose folder isn't trusted by Claude Code. A further change can follow for certain tasks in the Claude tab, which may afterward be moved to the cloud. These are the migration's rules for scheduled tasks.